Priya has inherited a Terraform repository from a colleague who left, and she wants one output that shows where an existing Anthropic workspace keeps its data and where its inference may run. The Anthropic Terraform provider (`anthropics/anthropic`, in public beta) answers this through the `anthropic_beta_workspace` data source, which looks up a workspace by its required `workspace_id`.

That data source has a read-only `data_residency` block with three attributes. `allowed_inference_geos` is a List of String holding the permitted inference geo values. `default_inference_geo` is a String, the geo applied when requests omit the parameter. `workspace_geo` is a String, the geographic region for workspace data storage. All three are read-only, so Priya can report them from the data source but cannot set them there.

```hcl
data "anthropic_beta_workspace" "inherited" {
  workspace_id = var.workspace_id
}

output "residency" {
  value = data.anthropic_beta_workspace.inherited.data_residency
}
```